Hundreds of field technicians at a solar installer will start using a troubleshooting assistant on Monday. The installer supplied its own bucket, and the assistant's developer, who has just created a dedicated workspace, wants evidence that the storage connection works.

Enterprise Frontier Safeguards (EFS) on Claude Platform has a verification step for this, done before any real traffic. The developer sends test requests that carry the installer's user profile ID and go through the workspace linked to the installer. On Amazon S3, the tests confirm that the attach took effect. On Google Cloud Storage, they confirm that objects arrive.

The installer does the checking, by looking in its own bucket for the new objects. These can take a while to appear, so the developer warns the installer in advance and leaves time before Monday. An accepted request is no proof, because an unlinked workspace accepts requests too.